A history tutor runs a small revision circle whose members change during the year, and he asks whether sharing can be managed from Claude, including taking access back. The Kuliko AI plugin in the Claude marketplace, which connects a Kuliko study library to Claude, lists seven sharing tools. Three deal with share groups themselves: `create_share_group`, `get_share_group` and `list_share_groups`. Two deal with membership: `add_share_group_member` and `remove_share_group_member`. The last two deal with shares: `list_outgoing_shares` and `revoke_share`. Going by the names, the tutor's needs correspond to creating a group, adding or removing members as the circle changes, listing outgoing shares and revoking a share. He gets the tools by selecting "Add to Claude" on the Kuliko AI marketplace page.